**Q: We never had any ZDR deal. Hoping to run nightly batches from a workspace with review disabled, so what's the catch?**

The batches are allowed. On Claude Platform, the Batch API works with Anthropic Human Review off as long as your organization has no Legacy Zero Data Retention (ZDR) arrangement.

Storage is the catch. Anthropic stores batches whether the review setting is on or off, so disabling it changes nothing there. The same is true in workspaces that use Enterprise Frontier Safeguards, the option for bringing your own storage and doing your own review. In those workspaces Anthropic stores the batches too, and your own team can't review the batch requests.